**Measuring Impact: adoption and productivity in Claude Enterprise**

Measuring Impact is the practice, in the Scaling Adoption phase of a Claude Enterprise deployment, of shifting from activity metrics to demonstrating business value. It draws on two kinds of measurement. Adoption, which covers active users, department penetration and feature usage, is tracked via the Admin dashboards and API. Productivity gains, which cover hours saved and tasks augmented, are measured through periodic user surveys. The focus is on outcomes that matter to leadership.